**New to this. How do I connect a lab machine to Claude Science with remote control?**

Remote control connects a Linux machine, Apple silicon Mac, or Windows PC with WSL over HTTPS, and code runs there in a sandbox.

1. Go to claude.ai/science, select **Add compute** under **Remote compute**, and copy the command.
2. Run the command in a terminal on the machine you're connecting.
3. Sign in with the same Claude account and organization, and answer yes to the questions. On a Mac, answer no to the GPU question unless you need the GPU, which takes extra setup.
4. When asked where to save results, press Enter for `~/claude-science-work`, or enter a new folder outside your data folders.
5. Back in the **Add compute** window, pick the machine and select **Start new chat**.